The Adaption plugin for Claude, which manages datasets and fine-tuning on Adaption, uses OAuth for sign-in. Users log in with their Adaption account and then pick which organization Claude is allowed to access. An API key is not needed to set up or use the connection.